"Which primer goes under this paint, and can I return an opened can?" A paint store's Claude chatbot answers both parts confidently. The developer cannot tell whether the primer advice came from the product sheets, and the return answer does not match store rules.

Two separate guardrails apply. The first reduces hallucination by grounding responses in the provided information, using fact-checking mechanisms and citations. That addresses the primer advice, which should trace back to the product sheets given to Claude. Anthropic's citations recipe is at https://platform.claude.com/cookbook/misc-using-citations.

The second is cross-checking information: verifying that the agent's responses align with the company's policies and known facts. That is the step for the return answer, which is compared with the store's actual rules. The paint store adds both, since each of its symptoms maps to a different one.